**Verifying that a webhook hook actually sends**

*I've got a Claude Agent SDK hook that should POST the tool name and time to a webhook after tool calls. It swallows errors, so how do I know it's really firing?*

Check from the receiving end, in three steps. First, register the callback under `PostToolUse`, the event that runs after a tool call succeeds. Second, change the webhook URL to an endpoint whose incoming requests you can watch. Third, send the agent a prompt that makes it use a tool. A POST with the tool name and timestamp should then arrive at your endpoint. Registration in TypeScript, where `webhookNotifier` is your callback:

```typescript
for await (const message of query({
  prompt: "Refactor the auth module",
  options: {
    hooks: {
      PostToolUse: [{ hooks: [webhookNotifier] }]
    }
  }
})) {
  console.log(message);
}
```

The same steps work with the Python SDK.